**Q: I'd written off memory stores because I thought they were limited to the first-party Claude API and we buy through a cloud provider. Was I wrong?**

Yes. Claude Managed Agents memory stores, which give agents memory that survives between sessions, are offered on four platforms: the Claude API, Amazon Bedrock, Claude Platform on AWS, and Claude Models on Google Cloud (Anthropic managed). The feature is in beta on every one of them.

Check the platform conditions before you build. Claude Platform on AWS and Claude Models on Google Cloud (Anthropic managed) don't allow memory stores for sessions on self-hosted environments. Amazon Bedrock works differently in another way: the agent uses service-run memory tools instead of a mounted directory, and memory store requests take the `managed-agents-2026-04-01` beta header.